Old tool results in a Claude conversation can be dropped on the server side once that conversation has grown long. Anthropic's Building blocks workshop program `06_memory.py`, in the `anthropics/cwc-workshops` repository, enables this alongside the memory tool within a single request. While the memory tool is generally available, the workshop README marks this second feature as beta (`context-management-2025-06-27`). Its name is context editing.